App Attest lets an app on iOS or macOS call Claude straight from the device. Of the four Claude API authentication methods for Claude Console organizations, it is the one assigned to those apps. What it reaches is specific: Messages and token counting, in one workspace. The app works with a short-lived access token, and there is no key to create, copy or rotate.